Four prospects for zero data retention (ZDR) sit in the spreadsheet of a video-captioning vendor whose customers apply to Anthropic directly. Claude Platform's application is for an end customer that meets all three conditions: it's an established company that Anthropic can verify from public records, it has a direct agreement with the vendor, and it uses the product for its own internal business use.

The first prospect, a long-standing manufacturer with a signed contract that captions staff training videos, fits. The second has no trace in public records and doesn't. The third reached the product through an agency's contract and has no direct agreement with the vendor, so it doesn't fit either. The fourth buys API access from the vendor, which makes it a `passthrough` user profile, and such a company can't get ZDR this way.